**`get_alerts` and `get_forecast` on the Kotlin MCP weather server**

`get_alerts` and `get_forecast` are the two tools of the Kotlin weather server in the Model Context Protocol (MCP) "Build an MCP server" tutorial. `get_alerts` gets weather alerts for a US state and requires one string, `state`, a two-letter code such as CA or NY. `get_forecast` gets the forecast for a location and requires two numbers, `latitude` and `longitude`. Forecasts cover US locations only, since the data comes from the National Weather Service (NWS) API. The server uses MCP protocol version 2025-11-25, so clients that support only 2026-07-28 cannot connect to it.